**Using AWS credentials to send a Messages API request**

An AWS access key ID, secret access key and session token can authenticate a request to Claude when the request is signed. In curl, the key pair is passed as `--user "$AWS_ACCESS_KEY_ID:$AWS_SECRET_ACCESS_KEY"`, the token travels in the header `x-amz-security-token: $AWS_SESSION_TOKEN`, and signing is switched on with `--aws-sigv4 "aws:amz:$AWS_REGION:aws-external-anthropic"`. This method is AWS SigV4 signing, and it is how the example request to the beta Create a Message endpoint (Messages API) authenticates on Claude Platform on AWS.